A virtual-agent campaign that functions on web while failing on mobile calls for a look at targeting and at credentials. Mobile should be included in the campaign targeting, and the same API key/environment pair should be in use in the WebView build. These two verifications are what the partner-built Zoom plugin in Anthropic's knowledge-work-plugins repository lists in its virtual-agent skill, on the Android troubleshooting page, under "Campaign Works on Web but Not Mobile".